Compaction, the beta Claude API feature that swaps older turns for a server-written summary, serves two purposes. First, it lets a long conversation or agent task stay inside the context window. Second, it holds the active context to a small size. The second purpose has its own value, since the quality of responses degrades as a conversation grows.